**Status rules for PAR and token responses that lack a string `error`**

HTTP status guides the handling when a Claude Platform OAuth (beta) pushed authorization request (PAR) or token response has no string `error`. Use the first rule that fits:

1. On a refresh, with any status, follow the refresh-failure procedure.
2. `501`: Anthropic turned the endpoint off. Don't retry.
3. `429` or `5xx`: retry with backoff, waiting at least as long as any `retry-after` header says.
4. Any other status is a fault in the request.

Send each retry from your own code, because an HTTP client's automatic retries might not run for such a response.